TrendAI Vision One uses Claude Opus-assisted vulnerability research to help enterprises across 185 countries identify exposure and mitigate risk through virtual patching. As Anthropic described it on May 21, 2026, validated findings also flow into the TrendAI Zero Day Initiative for coordinated disclosure, which helps protect at-risk systems up to 96 days before a vendor patch is available.